**I paused a misbehaving agent on our self-hosted Claude Managed Agents server and removed a risky tool from its configuration. Will the old sessions pick that up when I unpause?**

They won't. A session holds on to the set of tools it had when it started, so editing the agent's tools leaves existing sessions unchanged, and the tool you removed stays available in them.

You have two ways to handle each existing session. One is to update that session's own tools, which you should do while the agent's `status.type` is `paused`. The other is to archive the session. Archiving can't be reversed and the session can lose `/workspace`, so complete the sandbox stop steps and copy its files beforehand.